Typing hints in a Ruby crossword app come from Claude, and a late hint is useless, so a failed call should be abandoned at once. The same app builds tomorrow's puzzle theme overnight, and that one call deserves several more tries.

The `max_retries` option of the Anthropic Ruby SDK works at both levels. Passed to `Anthropic::Client.new`, it sets the default for all Claude API requests from that client. The built-in value is 2, and `0` disables retries. Passed inside `request_options` on a single call, it configures that request only:

```ruby
anthropic = Anthropic::Client.new(
  max_retries: 0 # default is 2
)

anthropic.messages.create(
  max_tokens: 1024,
  messages: [{role: "user", content: "Suggest a crossword theme for autumn."}],
  model: :"claude-opus-5-6",
  request_options: {max_retries: 5}
)
```

Hint requests omit `request_options` and get one attempt, while the overnight request can be retried up to five times.